**`session_root_dir` in hook input**

`session_root_dir` is a field that Claude Code 2.1.359 added to hook input on January 5, 2027. It held the folder that the session works from, such as the session's worktree. A shell `cd` did not move it, so the value stayed the same when a shell command changed directories.